Two settings need updating when script or network access is being blocked in a Zoom Contact Center web integration: the Content Security Policy (CSP) headers and the entries in the Marketplace domain allow list. Either the CSP or the allow-list can be the source of the block, and the visible symptom is a web widget that never loads. This diagnosis comes from the partner-built Zoom plugin in Anthropic's knowledge-work-plugins repository, whose Contact Center web troubleshooting guide files it under "Widget Does Not Load".